The canvas-design skill, part of Anthropic's anthropics/skills repository and meant for posters, art and other static designs, defines how much weight a user's request carries. It describes what Claude receives as some subtle input or instructions from the user. Claude is told to take that input into account and use it as a foundation, with the condition that it should not constrain creative freedom.